**The Marketing Plugin for Claude: Scope and Contents**

The Marketing plugin is listed in the Claude plugin marketplace at claude.com. Its listing presents it as a way to create content, plan campaigns and analyze performance across marketing channels, and names five areas of work that it covers: content creation, campaign planning, brand voice management, competitive analysis and performance reporting.

That work is divided among eight included skills, each aimed at one kind of task:

- brand-review
- campaign-plan
- competitive-brief
- content-creation
- draft-content
- email-sequence
- performance-report
- seo-audit

The listing shows seven of them as slash commands, written with a leading slash, as in `/seo-audit`. The content-creation skill appears in the list of included skills without a slash form.

Performance reporting illustrates what one skill delivers. The `/performance-report` command builds a marketing performance report that contains key metrics, trend analysis, wins and misses, and optimization recommendations placed in priority order. Its intended occasions include the close of a campaign and the preparation of recurring reports, such as weekly or monthly ones.

The plugin can also be linked to outside tools. The listing names MCP as the means of connection and gives Slack, Canva, Figma, HubSpot, Amplitude, Ahrefs and Klaviyo as examples of tools to connect, describing the result as a richer workflow.